**Q: I set an allow list for plugin marketplaces in our Claude organization, but an old unapproved marketplace is still there and people can still upload plugins. Did I break something?**

Nothing is broken; both are known limits of the lists. `strictKnownMarketplaces` (allow list) and `blockedMarketplaces` (block list) are checked when someone adds a marketplace from a Git repository. Marketplaces added before you set the lists aren't re-checked, so that old one stays until someone removes it. Uploaded plugins aren't checked against the lists at all. To stop users from uploading plugin files, go to Organization settings > Plugins & skills, open the "Policy" tab and turn off User-created skills.